A script that tags photos for a stock-image catalog worked in the morning with an Amazon Bedrock API key, also called a bearer token. It stopped being accepted after only a few hours, and the developer also plans to reuse it in a second AWS region.

The rules for short-term bearer tokens in Claude in Amazon Bedrock (`bedrock-mantle`) bear on both points. A short-term token is valid for up to 12 hours or until the AWS session that generated it ends, whichever happens sooner. A session that ends early takes the token with it. The token also works only in the AWS region where it was generated, so the second region needs a token generated there.

Its permissions are those of the IAM identity that generated it. That identity needs `bedrock-mantle:CallWithBearerToken` and `bedrock-mantle:CreateInference`.